**Fields in the Workspace object from the Claude API's Archive Workspace endpoint**

*I'm writing a struct for the archive response. What keys should I expect to see?*

The example response of the Claude API's Archive Workspace endpoint (`POST /v1/organizations/workspaces/{workspace_id}/archive`) is a Workspace object with eleven top-level keys: `id`, `archived_at`, `compartment_id`, `created_at`, `data_residency`, `display_color`, `external_key_id`, `name`, `tags`, `type` and `user_profile_id`.

Three of the example's identifiers start with a recognizable prefix:

```json
{
  "id": "wrkspc_01AbCdEfGhJkLmNpQrStUvWx",
  "external_key_id": "ekey_01SDCCSbTxrXDpWc1phhtcfK",
  "user_profile_id": "uprof_01SDCCSbTxrXDpWc1phhtcfK"
}
```

That is `wrkspc_` for the Workspace's `id`, `ekey_` for `external_key_id` and `uprof_` for `user_profile_id`. This list reflects one example response, so treat it as a sample of the shape.